**Having Claude dismiss or assign a GitHub security alert**

Dismissing, resolving, reopening, and assigning security alerts became possible through the built-in GitHub connector on 2026-12-15, when Claude Desktop v19.28495.1 shipped the change for third-party (3P) deployments. The default is that Claude asks before acting. The ability exists where `code_security`, `dependabot`, `secret_protection`, or `all` is among the values in the connector's `toolsets`.